**Porting guide: moving a session override from Python to another SDK**

This guide is for teams that prototype Claude Managed Agents (beta) sessions in Python and ship in Java, PHP, C#, Go or Ruby. The starting point is this Python call, which selects `claude-sonnet-5-6` and clears the system prompt for one session. On Amazon Bedrock, most session samples like it need changes.

```python
override_session = client.beta.sessions.create(
    agent={
        "type": "agent_with_overrides",
        "id": agent.id,
        "model": {"id": "claude-sonnet-5-6"},
        "system": None,
    },
    environment_id=environment.id,
)
print(f"Model: {override_session.agent.model.id}")
print(f"System: {override_session.agent.system}")
```

**Step 1: keep the form.** The `agent` parameter accepts a bare ID string, a pinned-version object with `type: "agent"`, or an overrides object with `type: "agent_with_overrides"`. Only the last alters parts of the configuration for a single session, so the port has to use it.

**Step 2: keep the omissions.** The overridable fields are `model`, `system`, `tools`, `mcp_servers` and `skills`. The call above leaves out the last three, so the session takes them from the referenced agent version.

**Step 3: translate the names.**

| API field | Name in other SDKs |
| --- | --- |
| `mcp_servers` | `mcpServers` (Java, PHP), `McpServers` (C#), `MCPServers` (Go) |
| `system` | `system_` (Ruby), `System` (C#, Go) |
| `inference_geo` | `inferenceGeo` (Java, PHP), `InferenceGeo` (C#, Go) |

C# and Go capitalize the MCP field differently, and Ruby adds a trailing underscore to `system`.

**Step 4: compare the output.** The `agent` object in the create response is the resolved snapshot, meaning the configuration after overrides are applied. The Python prints show the overriding model ID and the cleared system prompt, and the ported code should report the same two things.